**Just give me a curl command that renames a Managed Agents session.**

Renaming is done with Update Session, a beta Managed Agents endpoint of the Claude API at `POST /v1/sessions/{session_id}`. Put the session's ID in `SESSION_ID` and your API key in `ANTHROPIC_API_KEY`, then run:

```bash
curl https://api.anthropic.com/v1/sessions/$SESSION_ID \
    -H 'Content-Type: application/json' \
    -H 'anthropic-version: 2026-10-21' \
    -H 'anthropic-beta: managed-agents-2026-04-01' \
    -H "Authorization: Bearer $ANTHROPIC_API_KEY" \
    -d '{
          "title": "Order #1234 inquiry"
        }'
```

Swap `Order #1234 inquiry` for your own text of 1 to 500 characters. On success the API answers with HTTP 200 and the session object showing the new `title`.